Whether a Claude Platform workspace can take a customer's encryption key comes down to two questions. Does it use Enterprise Frontier Safeguards (beta)? Is it on the 30-day **Standard data retention** setting? A yes to either one allows the key to be attached, and two noes rule it out. This is the constraint that CMEK (customer-managed encryption keys) places on its use alongside zero data retention (ZDR).